A ticketing product needs quick labels on incoming tickets and slower, deeper write-ups for escalations. The developer wants price and speed side by side before picking Claude models.

| Model | Input / output per million tokens | Latency |
| :-- | :-- | :-- |
| Claude Fable 5.2 | $8 / $40 | Moderate |
| Claude Mythos 5.2 | $8 / $40 | Moderate |
| Claude Opus 5.6 | $4 / $20 | Moderate |
| Claude Sonnet 5.6 | $2 / $10 | Fast |
| Claude Haiku 5.5 | From $0.10 / $0.50 | Fastest |

Size does not decide the matter, since all five have a 1M-token context window and 128K max output on the synchronous Messages API. Claude Haiku 5.5 is the fastest and cheapest candidate for labeling. Claude Mythos 5.2 requires organization verification. The latency labels are relative to the current lineup, and actual latency depends on prompt length, output length and thinking effort.